Where a Claude Enterprise organization's data is stored and where Claude's models process its requests are two distinct questions. Only the second one is answered by the setting called US-only inference, which usage-based Enterprise plans can turn on to keep model processing in the United States. Having the setting on therefore says nothing about the location of the organization's stored data.